**One team should reach our staging workspace on Claude Platform on AWS but not production. Do I remove them from the production workspace's user list?**

No. Adding or removing users from individual workspaces isn't available on Claude Platform on AWS. Workspaces are its primary IAM resource, so you grant or deny access in AWS IAM policies, using each workspace's ARN (Amazon Resource Name):

```text
arn:aws:aws-external-anthropic:{region}:{account-id}:workspace/{workspace-id}
```

There's no separate identifier to look up. The resource segment carries the same `wrkspc_`-prefixed ID that your API calls pass in the `anthropic-workspace-id` header. A filled-in ARN looks like this:

```text
arn:aws:aws-external-anthropic:us-west-2:123456789012:workspace/wrkspc_01AbCdEf23GhIj
```

Grant the team access to the staging workspace's ARN, and deny access to the production one.